An executed engagement letter, an adjusted budget or a refreshed hold is filed as Administrative. A change of outside counsel, or someone new being looped in, is a Stakeholder event. When severity or likelihood moves, the type is Risk re-assessment. Settlement offers in either direction, authority updates and shifts in posture fall under Strategy. Claude uses these definitions when logging matter events with the `matter-update` skill of the litigation-legal plugin in anthropics/claude-for-legal.